Mirrored history for restarting the Python tool runner

A mirrored history is a copy of the conversation that an application builds itself while iterating the Claude API's streaming beta tool runner, `client.beta.messages.tool_runner(...)` with `stream=True`, in the Python SDK. It is the recovery path after a `ValueError`, which is raised for unparseable tool input: the application starts a new runner from that copy. Two limits make the copy necessary. The Python runner exposes no `params` read from which to recover its state, and a runner that has been consumed cannot be iterated again.